**Q: We're scoping a project on Amazon Bedrock. Beyond summaries, what kinds of jobs can Claude do with a PDF?**

Claude on Amazon Bedrock handles a range of PDF tasks:

- It can extract and summarize key information.
- It can answer specific questions about the document's content.
- It can analyze the document's structure and formatting.
- It can process multi-page documents efficiently.
- It can work with PDFs that contain both text and images.

You send the PDF in a `"document"` content block of a user message and write the task in a `"text"` block beside it. The instruction might request a one-sentence summary, ask a targeted question about what the file says, or ask how the document is organized.